**Spot the mistakes: a junior admin's notes on a CMEK key**

These notes describe creating an AWS KMS key for customer-managed encryption keys (CMEK) on Claude Platform on AWS. Four lines are wrong. Find them before reading the corrections.

1. Signed in to our separate security account, to keep keys together.
2. Switched to the workspace's region and clicked **Create key**.
3. **Configure key**: Symmetric, Encrypt and decrypt, origin KMS, multi-Region.
4. **Add labels**: alias `anthropic-cmek`.
5. **Define key administrative permissions**: selected my own role.
6. **Define key usage permissions**: selected nobody, left **Other AWS accounts** blank.
7. **Edit key policy**: pasted our statements below the ones already there.
8. **Review**: clicked **Finish**, opened the key under **Customer managed keys**, copied its ARN.

**Corrections**

*Line 1.* The key belongs in the AWS account that hosts the organization.

*Line 3.* **Regionality**, under **Advanced options**, must be Single-Region key. Anthropic rejects multi-Region keys when the key is added in Claude. The other three choices on this line are right.

*Line 5.* No key administrators should be selected. The key policy written for this setup already gives the AWS account full admin control.

*Line 7.* The step is to click **Edit** and replace the whole policy with the prepared one.

**Lines that were correct**

Line 2 matches the rule that the key and the workspace share a region. Line 6 is right because the prepared policy already grants the access that's needed. Line 4 is fine as a label, though the alias ARN is rejected in Claude, so the key ARN copied in line 8 is the value to pass along. The six wizard screens also appear in their real order.